The XO Medtech plugin for Claude includes five skills. They are `campaign-health-check`, `daily-outreach-todo`, `draft-in-my-voice`, `plan-outreach-sequence` and `push-approved-to-crm`. Each one covers a separate part of outreach work on an XO Medtech campaign, and the plugin's marketplace listing shows them alongside its connector, Xo.